Whenever Marguerite, a data engineer, asks Claude Code to fix a reporting query, she ends up running lookups against the warehouse herself and pasting rows back into the terminal. She wants Claude to fetch what it needs at the moment it needs it.

A standard MCP server is the fit. With one connected, Claude queries the server during a task or subscribes to its events, which gives Claude Code on-demand access to read or query a system such as hers.

She does not need a channel for this. A channel is also an MCP server, but one that pushes messages, alerts, or webhooks into a running session so Claude can react to them. Channels are in research preview and must be opted in per session with `--channels`. Marguerite's lookups start from the task Claude is working on, so the standard kind covers them.